# Reading and searching with the local Microsoft 365 connector

The local Microsoft 365 connector for Claude Desktop gives Claude a set of tools that look things up in Microsoft 365 without changing anything. The families below cover mail, files, notes, and identity. Some tools depend on a Microsoft Graph scope, which is a permission that the connector requests at sign-in.

**Outlook.** `outlook_email_search` searches mail, and `outlook_calendar_search` searches calendar events. Two tools help with scheduling: `find_meeting_availability` finds free meeting times, while `outlook_find_available_time` finds open slots for a meeting between the user and specific participants.

**SharePoint and OneDrive.** Both stores are searched by `sharepoint_search` and `sharepoint_folder_search`. To locate a SharePoint site there is `sharepoint_find_site`, which requires Claude Desktop 19.39161.0 or later. The pair `sharepoint_get_lists` and `sharepoint_get_list_items` finds a site's lists and its pages library and reads a list's items.

**OneNote.** `onenote_list_notebooks` lists notebooks with their sections, and `onenote_list_pages` lists the pages of a section. They need `Notes.Read` or `Notes.Read.All`, which are outside the standard read set, need admin consent, and require Claude Desktop 19.9903.0 or later.

**Identity.** `get_me` returns the profile of the signed-in user. `get_granted_scopes` reports the scopes that Microsoft Entra grants the connector for that user. `search_people` looks people up by name or email address and returns their contact details, provided that `People.Read` is granted.

One tool cuts across these families. `read_resource` fetches a specific item, such as a message, an event, a file, or a OneNote page, so it is the tool for opening one item rather than searching for many.